Marek, who runs a small online shop, found a free download on a forum that promises to teach Claude a bookkeeping workflow. He doesn't know the author and figures a bundle of instructions can't do much harm.

The download is a skill, an extension that gives Claude specialized knowledge and workflows, and it can hold more than text. Skills may include third-party packages and software, or instruct Claude to install them, for use while completing a task.

Two risks are the most significant. Prompt injection lets Claude be manipulated into executing unintended actions. Data exfiltration is caused by malicious package code or by prompt-injected data leaks. Anthropic has implemented several mitigations for these risks, but skills should still be installed only from trusted sources, and one from an unknown forum author needs a review before it is enabled.